Two minutes is enough to get working defaults for a registry watchlist, an update cadence and a permissive-by-default allowlist (the allowlist being what gates the installation of community legal skills). The only information gathered in that time is who the user is by role and which practice area or areas they work in. This short option is the quick setup of `/legal-builder-hub:cold-start-interview`, in the `legal-builder-hub` plugin of Anthropic's claude-for-legal repository.